**After running evals on my Claude Code plugin, git shows a new `evals/results/` folder I never created. Should I commit it with the cases?**

No, ignore it. Each `claude plugin eval` run writes to the plugin's `evals/results/` directory, and that directory should go in your `.gitignore`:

```text
evals/results/
```

It sits next to your case directories under `evals/`, but it holds output from runs, not test definitions. The `Report:` line printed after the summary table points into it, with a path such as `/Users/you/my-plugin/evals/results/2026-09-10T17-02-11-482Z/report.html`. That report shows each grader's verdict and explanation for every run. The `claude plugin eval` command is available in Claude Code v2.1.269 or later.